**Q: Do we have to adopt Enterprise-managed authorization so that offboarding goes through our IdP?**

No. For Claude Enterprise connector access, offboarding runs through your identity provider (IdP) in both setups: when members connect their own accounts, and when you use Enterprise-managed authorization (EMA). What EMA changes is provisioning. It lets you grant connector access centrally through the IdP, so everyone in scope gets an enabled connector on first login instead of connecting individually, and it works only for connectors whose provider supports it. Choose EMA if you want a connector to be live for the group you scoped it to; the offboarding route stays the same whichever you pick.